Darnell writes the Windows software that a community orchestra uses to put its concerts on air. He needs to learn whether going live worked, whether ending the transmission worked, and what answer came back when the app asked for its current state.

Three broadcast streaming callbacks on `IZoomVideoSDKDelegate`, the event interface of the Zoom Video SDK for Windows, deliver those responses. Each carries a `bSuccess` flag. `onStartBroadcastResponse` also passes a `channelID`, `onStopBroadcastResponse` passes only the flag, and `onGetBroadcastControlStatus` adds a `ZoomVideoSDKBroadcastControlStatus`.

```cpp
void onStartBroadcastResponse(bool bSuccess, const zchar_t* channelID) override {
    // Called when start broadcast response received
}

void onStopBroadcastResponse(bool bSuccess) override {
    // Called when stop broadcast response received
}

void onGetBroadcastControlStatus(bool bSuccess,
                                 ZoomVideoSDKBroadcastControlStatus status) override {
    // Called when get broadcast status response received
}
```

Darnell checks `bSuccess` in each method before updating his on-air indicator. The Zoom plugin's delegate methods reference names broadcast streaming among the additions in SDK v2.4.x.